**Review notes: three `/goal` conditions in Claude Code**

In Claude Code, `/goal` sets a completion condition. Claude keeps working turn after turn until a fast evaluator confirms the condition, rather than stopping as soon as it believes the job is finished. The evaluator sees only the session transcript, and each draft below is judged against that limit.

**Draft 1**

```
/goal the billing code feels clean
```

Rejected. Nothing Claude outputs can confirm a feeling, so the evaluator has no evidence to check.

**Draft 2**

```
/goal all tests in src/billing pass, and the type checker reports zero errors
```

Approved. Both halves can be verified from output that Claude actually produces: the results of the test run and the type checker's report. If the goal turns out to be wrong or is no longer wanted, cancel it with:

```
/goal clear
```

**Draft 3**

```
/goal keep an eye on the deploy
```

Use a different feature. This text names an ongoing activity and gives no state that counts as done. Watching an external process is what loop is for. Loop in Claude Code reruns a prompt on an interval between turns, with either a fixed or a self-paced schedule, so Claude can poll a deploy or a CI run and act when the state changes.